Under fallback credit, Claude Platform bills the retry of a refused request as though the conversation had been running on the second model from the start. A refusal here is a decline by the safety classifiers that some Claude models have, and the retry sends the request to another model. The result of this billing rule is that the prompt-cache write, the charge for storing a prompt prefix in the cache, is not paid twice.